Files belonging to other matters are off limits during a triage unless `Cross-matter context` is `on`. For the active matter, context and overrides come from its `matter.md`, and results are saved in its own folder, named by the matter's slug:

```
~/.claude/plugins/config/claude-for-legal/ai-governance-legal/matters/<matter-slug>/
```

These rules apply when matter workspaces are enabled, and they are instructions to Claude in use-case-triage, the AI use case classification skill in the ai-governance-legal plugin of Anthropic's claude-for-legal repository.